`ProcessingStatus` is the batch property that C# code checks while waiting for a Claude message batch to finish. With the Message Batches API in the Anthropic C# SDK, a loop keeps running as long as the value is not "ended". Each pass pauses, for example for 60 seconds, and then replaces the `batch` variable with a fresh copy from `client.Messages.Batches.Retrieve`.

```csharp
while (batch.ProcessingStatus != "ended")
{
    await Task.Delay(TimeSpan.FromSeconds(60));
    batch = await client.Messages.Batches.Retrieve(batch.ID);
}
```